Any workspace lacking 30-day retention, the Default Workspace among them, gets zero data retention (ZDR) on the covered Claude models once access is on in the organization that serves your customers ("end customers"). To keep ZDR from reaching end customers who aren't eligible, set up their workspace first, and send their requests to these models only afterward. For a company that has Legacy ZDR, what grants this access is accepting the Platform Zero Data Retention terms in Anthropic's Verification Portal.